The team behind a Claude-powered travel-booking agent has just run its unchanged setup several times to learn how much the eval wobbles on its own. Now they want to compare models and effort levels, and an engineer proposes another batch of baseline runs to see where the money goes.

That extra batch can be skipped. In a cost-reduction search for a Claude app, the repeated baseline runs set the noise bar, the number stating how large a difference must be to count as real. The same runs also feed the round-0 diagnostic of the model×effort walk, which is the step that compares combinations of model and effort setting.

The team reads two things out of the transcripts while measuring the bar: the output-token share and the number of turns per task. One set of repeats serves both measurements.